**Can our development team put donor names and gift amounts into Claude?**

*I run fundraising at a small nonprofit and we just got Claude Team seats. I assumed anything with a donor's name on it was forbidden. Is that right?*

That assumption is stricter than necessary. Most donor and client information can go into your organization's Claude account, on either the Team or Enterprise plan, provided it stays within your organization's own AI use policy. Donor data such as names and giving history is allowed on exactly those terms. Your policy sets the boundary, so check what it says. In Claude Academy's example nonprofit policy, bulk donor exports, wealth screening and major-gift research on named individuals need a conversation with the policy owner first.